A car dealership group has one staff tool that invites salespeople to its Claude Enterprise (claude.ai) organization, changes their roles and removes them. Some of those actions come back as 400 errors, and the developer wants to gray out the ones that cannot succeed.

The Admin API refuses a write when the identity provider, the company's sign-in system, already controls that job. Each action can be checked against the provider's setup:

| What the identity provider controls | Modes | Request that returns 400 |
| --- | --- | --- |
| Provisioning users automatically | JIT or SCIM | Creating an invite |
| Roles | Advanced SSO or advanced SCIM provisioning | Updating a role |
| Membership | SCIM provisioning | Removing a member |

For example, the invite button should be disabled when JIT provisions users, and the remove button should be disabled when SCIM provisioning manages membership.